Some files that a Claude skill depends on end up in the finished product and are not meant to be loaded into the context window. A skill is a self-contained package of instructions and resources that extends what Claude can do. When a skill needs files of this kind for its final output, they belong in a folder named `assets/`. That rule comes from skill-creator, a guide to building skills that ships in the financial-analysis vertical plugin of the anthropics/financial-services repository on GitHub.